**Q: New `cc_entrypoint` value in our LLM gateway logs from Claude Code. What is it, and can we drop it?**

`cc_entrypoint` holds the name of the Claude Code app in use. Claude Code 2.1.346 added it to `metadata.user_id` in requests that go through an LLM gateway, which is why it appears in what your gateway receives.

You can leave it out by setting this variable:

```bash
CLAUDE_CODE_ATTRIBUTION_HEADER=0
```

With that value set, `cc_entrypoint` is omitted from `metadata.user_id`. Without it, gateway requests from Claude Code 2.1.346 include the name of the app that made them.